**Where does Claude's Notes connector actually run? I assumed it was a cloud link to my Apple account.**

It runs on your own computer. The connector is called "Read and Write Apple Notes", and it is a desktop extension, meaning it works inside the Claude desktop app on a Mac. Through it, Claude reads and writes the Apple Notes app on that same machine. If you ask Claude to save a stretching routine as a note, for example, the note is written into Apple Notes on the Mac where the Claude app is running. To use the connector you need the Claude desktop app installed on a Mac, with the extension enabled under Desktop extensions.